**Would moving from `user` to `developer` unlock more resources for me?**

*I want to delete a stale environment on our self-hosted Claude Managed Agents server and figured I just need the next role up.*

That change wouldn't help, because `developer` and `user` have identical access to resources. Either role sees and changes only the agents, skills, sessions, vaults, and memory stores that the caller created. For environments, both can list them, read them, and run sessions in them.

Deleting an environment takes `admin` or the server API key. The same goes for creating or changing environments and creating their keys. Those two also see and change everything, so ask an administrator to remove the stale environment.